A deputy general counsel once spent an afternoon marking up minor clauses in a long supplier contract, then found a term near the end that her team would never sign. She wants that kind of term surfaced first. The vendor-agreement-review skill in Anthropic's commercial-legal plugin (repository anthropics/claude-for-legal) relies on the team's playbook to name the one deal-breaker to check first. If the contract contains it, the skill tells Claude to flag it at the top of the memo and stop the detailed review. The skill explains with an example: "There's no point spending 30 minutes on liability caps if the agreement gives the vendor rights to use customer data for training." The actual deal-breaker is whatever her team has recorded in its playbook at `~/.claude/plugins/config/claude-for-legal/commercial-legal/CLAUDE.md`.